Some mornings, a school district's bus route dataset is missing stops that show up in the file a few minutes later. The JavaScript job that collects it quits listening as soon as the first score comes back.

The dataset is produced as an outcome in Claude Managed Agents (beta), where a separate grader scores each iteration against a rubric and emits `span.outcome_evaluation_end`. That event marks the end of one grading pass. When its `result` is `needs_revision`, the agent starts another iteration and the session keeps running, so a loop that breaks on this event alone stops too early. After `max_iterations_reached`, the agent may also run one final revision.

Exit on the idle condition instead:

```javascript
if (event.type === 'session.status_idle' && event.stop_reason?.type !== 'requires_action') {
  break;
}
```

The evaluation event can still be read inside the loop to record `result` and `explanation`.